When Claude reports a failed API request over a Claude Tag authorization server connection, asking it why your server said no won't get you the reason. Claude knows that the request failed, not what caused the refusal. The explanation sits with the OAuth 2.0 authorization server you run, in the error it produced, such as a `400` with `{"error": "invalid_grant"}`, and in whatever it logged. Search those logs for the refused JWT bearer grant.